**Q: If I go quiet for a while, do I lose my MCP Member or Maintainer role? How hard is it to come back?**

You may be moved to emeritus status, which keeps your recognition but carries no duties or privileges. The Model Context Protocol (MCP) project sets different thresholds for the two roles.

A Member with no contributions for 3 months may be moved to emeritus status, and a returning Member goes through a simplified re-familiarization. A Maintainer with no contributions for 6 months may be moved to emeritus status after Core Maintainer review, and that move revokes merge rights. A returning Maintainer repeats the security and governance onboarding. In both cases the move is something that may happen, not an automatic result of the deadline.